The Shortened session length duration, which is the maximum session length for a Claude Enterprise organization or Console account, can be changed at any time by selecting a new value from the dropdown. Choosing a shorter duration has two effects. Sessions older than the new duration expire immediately, and sessions scheduled to expire beyond the new duration have their expiration shortened accordingly.